**Which value identifies the Google Cloud project when changing its data controls?**

A Google Cloud project has both a number and an ID, and the Claude API expects the number in the path when an organization changes that project's encryption key or storage bucket settings for Claude on Google Cloud's Agent Platform. For project number `123456789012`, the request is:

```
POST https://api.anthropic.com/v1/organizations/providers/google/projects/123456789012/data_controls
```

Ownership of the project has to be proved by the organization beforehand. This POST route, with `project_number` as its path parameter, is the beta endpoint named Update Google-Managed Project Data Controls.